**An old log entry shows somebody viewing a Claude Design design system they were never invited to. How did they get in?**

Look at the optional `access_via` field on the `design_project_viewed` event in the Compliance API feed (`GET /v1/compliance/activities`). It records how the viewer was authorized:

- "owner": the project's owner.
- "member_grant": an individually invited member.
- "org_link": org-wide link sharing.
- "trusted_service": an authorized agent.
- "design_system_reference": an indirect read of a design system through a project that uses it.

For an uninvited person, "org_link" or "design_system_reference" would explain the read. This works only for past events, since `design_project_viewed` is retired and project content reads are no longer recorded.